An interactive-fiction publisher runs each story app in its own Anthropic workspace. A developer on the moderation tooling wants one service to fetch a flagged message, whichever app it came from, and plans to script the whole setup himself.

The Safety Cases API has an endpoint that reads a flagged message from any workspace in the organization. A Workload Identity Federation token, minted from an identity provider's JWT under a federation rule, can call it when the rule's `oauth_scope` is `flagged_messages:read`.

Such a rule comes with three requirements. An organization admin must create it in the Claude Console. The service account it targets needs the `admin` organization role. Afterward, only an organization admin can edit the rule or change its issuer's signing keys. The developer therefore asks an organization admin to create the rule and handle later edits, and writes only the service that uses the token.